# Worked Example: Listing Sessions on Google Cloud (Anthropic Managed)

A developer uses Claude Managed Agents on Google Cloud (Anthropic managed) and wants to see the sessions in a workspace. The operation is List Sessions, a beta endpoint of the Claude API whose basic form is `GET /v1/sessions`. The developer assembles the curl request in three parts.

The URL comes first. It starts at `https://claude.googleapis.com/v1/projects/`, continues with the project held in `$ANTHROPIC_GOOGLE_CLOUD_PROJECT`, uses the location `global`, names the workspace held in `$ANTHROPIC_GOOGLE_CLOUD_WORKSPACE_ID`, and finishes with `/invoke/v1/sessions`. Both identifiers are path segments. The equivalent call on Claude Platform on AWS is arranged differently, with the workspace ID sent in an `anthropic-workspace-id` header.

Next is the credential. The developer lets the shell run `gcloud auth application-default print-access-token` and places the resulting Google Cloud access token after `Bearer` in the `Authorization` header.

Last come two headers whose values match those of the `api.anthropic.com` and Claude Platform on AWS versions of the call: `anthropic-version: 2026-10-21` and `anthropic-beta: managed-agents-2026-04-01`.

```bash
curl https://claude.googleapis.com/v1/projects/$ANTHROPIC_GOOGLE_CLOUD_PROJECT/locations/global/workspaces/$ANTHROPIC_GOOGLE_CLOUD_WORKSPACE_ID/invoke/v1/sessions \
    -H 'anthropic-version: 2026-10-21' \
    -H 'anthropic-beta: managed-agents-2026-04-01' \
    -H "Authorization: Bearer $(gcloud auth application-default print-access-token)"
```

The `Authorization` line uses double quotes so that the shell substitutes the token, while the two fixed headers use single quotes. List Sessions answers with a `data` array of sessions and a `next_page` cursor, which is null when no more results remain.